**Q: I've run a few sessions and want a quick dump of everything my agent remembered, filenames and text. What does the Python loop look like?**

List the Claude Managed Agents memory store with `view="full"` so that content is included, iterate over `page.data`, keep the entries where `memory.type == "memory"`, and read `memory.path` and `memory.content` from each:

```python
page = client.beta.memory_stores.memories.list(store.id, view="full")

for memory in page.data:
    if memory.type == "memory":
        print(f"=== {memory.path} ===")
        print(memory.content)
        print()
```

`client` is an `Anthropic()` client from the Python SDK, and `store` is the memory store, the container of text files attached to your sessions. In the Claude Cookbook shopping-assistant example of April 24, 2026, this loop printed `=== /preferences.md ===` followed by the customer's saved preferences. Memory stores are in public beta, so the API may change before general availability.